**Reference: the nine tools of the G2 MCP server**

The G2 MCP server is offered as a plugin on the Claude marketplace, where it is presented as a way to bring real-time Buyer Intent and review insights from the G2 platform into AI workflows. Its listing names nine tools, and each name begins with one of three verbs.

Two tools begin with `browse`:

```
browse_competitive_intelligence
browse_product_buyer_intent
```

Four tools begin with `list`:

```
list_categories
list_my_products
list_product_reviews
list_products
```

Three tools begin with `show`:

```
show_category
show_product
show_product_review
```

Each `show` name has a plural counterpart among the `list` names. `show_category` sits beside `list_categories`, `show_product` beside `list_products`, and `show_product_review` beside `list_product_reviews`. The remaining `list` tool, `list_my_products`, has no `show` name of its own, and neither do the two `browse` tools.

The wording of the names overlaps with the server's stated purpose. G2's marketplace listing says the server lets AI summarize in-market buyer research, competitive interest and customer sentiment from the G2 platform. Buyer intent appears in the name `browse_product_buyer_intent`, the word "competitive" appears in `browse_competitive_intelligence`, and reviews appear in both `list_product_reviews` and `show_product_review`. The tagline above the description, "Bring real buyer signals into AI workflows," covers the plugin as a whole.